**Cheaper compaction and 74% fewer re-renders**

About 74% of the prompt input re-renders that happened during turns were eliminated in one release of Anthropic's coding tool. That release also made compaction faster and cheaper through prompt cache reuse, which became possible because the request sent to the summarizer now preserves images. Renaming stopped waiting as well: instead of being silently queued while Claude was processing, `/rename` began working at that time. These three improvements belong to Claude Code 2.1.70.